**Q: I've used telephony APIs for years. How is AgentPhone supposed to be different?**

AgentPhone's listing in the Claude marketplace draws the line at the direction of communication. It describes traditional telephony APIs as built for one-way alerts and OTP codes (one-time passcodes), and it says that AgentPhone is built for two-way conversation instead. By its account, an agent can read an incoming text thread or handle a live call, understand it and respond in context, "just like a person would." That comparison is AgentPhone's own claim about its connector, which gives AI agents their own phone line for messaging and voice calls.